**I interrupted my Managed Agents session, but tool calls from the workflow are still hanging. How do I cancel them?**

Answer every one of them. In Claude Managed Agents (beta), a thread of a workflow run (the background execution of the agent's multi-agent program) can still be waiting on your client after an interrupt. Deny a call that asks for confirmation. For a custom tool call that is already allowed, return a result with `is_error` set to `true` and explain the reason in `content`. In Python, where `event` is the `agent.custom_tool_use` event:

```python
client.beta.sessions.events.send(
    session_id,
    events=[
        {
            "type": "user.custom_tool_result",
            "custom_tool_use_id": event.id,
            "is_error": True,
            "content": [{"type": "text", "text": "Canceled: the user interrupted."}],
        },
    ],
)
```

A denial is a `user.tool_confirmation` event with `tool_use_id` set to the event's `id` and `"result": "deny"`.